**We're halfway through rolling out a Claude Desktop update. Can I add OneNote access to the local Microsoft 365 connector now and let older laptops ignore it until they catch up?**

Wait until every device has updated. Five scopes require Claude Desktop 19.9903.0 or later:

- `User.Read.All`
- `Notes.Read`
- `Notes.Read.All`
- `Notes.ReadWrite`
- `Notes.ReadWrite.All`

An earlier version doesn't ignore these names. It rejects the connector's whole `managedMcpServers` entry, so the laptops that haven't updated would be affected for the entire connector configuration and not only for OneNote.

There is a second prerequisite for the same scopes. Grant admin consent for them in Microsoft Entra before you list them in the `scope` field, because Microsoft Entra otherwise refuses the whole token request with `AADSTS65001`.